A media archivist's IT contact has restricted Claude to one folder path in Cloud Storage and assumes that other objects are out of reach. The restriction is a Claude Tag bundle's method and path limits, and the calls run as the Google Cloud identity of Claude Code's self-hosted Agent Proxy.

Those limits check only what a request shows. A batch or copy request can therefore act on other objects that the identity can reach.

To refuse batch requests, he turns on at least one block type in the `SELF_HOSTED_AGENT_PROXY_BLOCK_DANGEROUS_CLOUD_CALLS` environment variable and restarts the proxy. Choosing the `storage` type also covers some Cloud Storage copies, though not all of them. The blocks are best effort, so the identity's roles remain the limit, granted per bucket.